**Q: How should I log a `session.error` event from a Claude Managed Agents stream in Ruby? And is the session done at that point?**

A: Log it with a nil-safe read and keep going. Ruby's `&.` operator guards against a missing `error` object, and the `||` supplies a fallback label:

```ruby
stream.each do |event|
  case event.type
  in :"session.error"
    puts "\n[Error: #{event.error&.message || "unknown"}]"
  in :"session.status_idle"
    break unless event.stop_reason.type == :requires_action
  in :"session.status_terminated"
    break
  else
    # other event types
  end
end
```

The error branch has no `break` on purpose. The session's work can remain open after the error, so closing the stream from `client.beta.sessions.events.stream_events` there would stop you from seeing what follows. Leave only on termination, or on an idle event whose stop reason isn't `:requires_action`.